**`sources` in a Get Slack Channel response**

`sources` is an object in the response of the Claude API's beta Get Slack Channel endpoint (`GET /v1/organizations/claude_tag/slack_channels/{id}`). It names the settings level that each value of the Claude Tag channel comes from, and it does so whether or not the request passes `include_inherited`, the query parameter that resolves inherited settings. A caller uses `sources` to decide whether a value is the channel's own or an inherited one. Checking whether the value is null is not the way to make that decision.